Consider an application that sends traffic to Claude Opus 5.6 and re-runs declined requests on Claude Opus 5.5. When its primary model becomes Claude Fable 5.2, the backup setting has to change too, so search the configuration for `claude-opus-5-5` wherever a fallback model is named. The replacement must come from the models Claude Fable 5.2 allows in that role, its permitted fallback targets.